**Q: Checking my understanding: when I use the BoldTrail plugin in Claude, it sees only what's tied to my own account and role, and whatever it does is done as me?**

Yes on both points. The BoldTrail plugin for Claude only recognizes the contacts, offices and records associated with the BoldTrail account you signed in with and with your role. Records outside that association are not recognized by the plugin. Every action is also performed as you, whether it is adding a note to a contact, completing a task, assigning a Smart Campaign or sending an email. For an agent, a team lead or a broker alike, the signed-in account and role set the scope.